**Applying after a failed run paused your deployment**

When a Claude API deployment pauses automatically after a failed run, the next `ant apply` in the `ant` CLI is refused, just as it would be after a manual pause or unpause. All of these register as outside edits. First confirm that no one else changed your resources, because the override replaces their changes too. That override is `--force`; pass it for a single apply, and don't expect it to unpause the deployment.